A prompt such as "Find why the deploy failed" contains spaces, so it can't be pasted as is into a link that prefills a Claude Code session in the Claude mobile app. Each space becomes `%20`, giving `Find%20why%20the%20deploy%20failed`. Writing it with plus signs, as in `Find+why`, is the form to avoid. This follows from the general requirement for `https://claude.ai/code/new` links that all parameter values be URL-encoded, with `%20` rather than `+` for spaces.

```text
https://claude.ai/code/new?repo=acme/web-gateway&q=Find%20why%20the%20deploy%20failed
```